On her first morning after a transfer to a new division, Renée found that she had been logged out of Claude for Government on both her browser and her desktop application, well before any time limit should have applied.

Claude for Government sessions, meaning individual sign-ins, can end early. The ways include these:

* The user signs one out from the **Sessions** tab in the web portal.
* The user selects **Sign out** in the page footer, which ends the session currently in use.
* An administrator signs the user out everywhere, which ends every session.
* The agency moves the user to another organization, which ends the sessions they already have.
* An administrator deactivates the account or the organization, which immediately invalidates every session.

Renée's agency had moved her to another organization, so her existing sessions ended with the move.